Claude's beta and research preview features, which Anthropic offers before general availability, are not all available on the same plans. Availability varies by plan, so a feature's appearance on the current list does not tell you whether your plan includes it. The Claude Help Center article for the individual feature is the place to confirm which plans support it.